**How do I detect that a server tool or MCP call in Claude's response hasn't run yet, and am I supposed to execute it myself?**

Compare IDs. In a Claude Messages API response, a `server_tool_use` or `mcp_tool_use` block has no result when no later block in that response has the block's `id` as its `tool_use_id`. You don't execute the call. The API runs it when you send the next request.

In a conversation with async tools, the response's `stop_reason` determines what that request contains:

* `pause_turn`: send the response back with no `user` message after it.
* `tool_use`: answer the `tool_use` blocks in one `user` message.
* Another value, such as `max_tokens`: leave the response out of `messages`.